Members of a chess club read an agent's game commentary in a chat room. After the Ruby bot rejoined a running analysis, repeats appeared, and the developer tried filtering them by comparing message text.

Claude Managed Agents gives every event an `id`, and that id is the key for deduplication after a reconnect. The client opens the stream, fills a `Set` with the ids from the listed history, and begins each live iteration by skipping known ids and recording new ones. Using the Anthropic Ruby SDK:

```ruby
require "set"

stream = client.beta.sessions.events.stream_events(session.id)
seen_event_ids = Set.new
client.beta.sessions.events.list(session.id).auto_paging_each { |past| seen_event_ids << past.id }

stream.each do |event|
  next if seen_event_ids.include?(event.id)
  seen_event_ids << event.id
  case event.type
  in :"agent.message"
    event.content.each { |block| print block.text }
  else
    # ignore other event types
  end
end
```

An `ask` call in the history that has no confirmation and no result still needs an answer, even though its id is in the set.